A `[verify]` tag on every citation, together with a reviewer note above each deliverable stating that sources weren't verified, is what Anthropic's Corporate Counsel Plugin (`corporate-legal`) produces when it has no research tool. The skills still function in that state, but the checking stays with the user. Since the citation guardrails rely on such a tool, the plugin's README advises connecting one before anything else, and the tool it names is CourtListener.